A bakery owner asks Claude to help plan next month's ingredient orders and gets a useful answer, but it arrives as text in a chat window. She then has to retype everything into Excel, and she wonders whether she can skip that step.

Anthropic announced on September 9, 2025 that Claude could create and edit Excel spreadsheets, documents, PowerPoint slide decks and PDFs directly in Claude.ai and the desktop app. Before this file creation feature, a user received only text responses or in-app artifacts. With it, the user describes what is needed, uploads any relevant data, and gets ready-to-use files in return. For the bakery owner, that means uploading her order records, describing the spreadsheet she wants, and receiving an actual Excel file instead of text to copy by hand.